**Q: I've run basic scenarios on my Claude skill. What would a more thorough check look like?**

For deeper validation of a skill (custom instructions in a SKILL.md file), Anthropic's guide to creating Skills suggests two kinds of tests.

Triggering tests check whether the skill activates when expected. Try explicit requests ("use the financial datapack skill to analyze this company") and natural ones ("help me understand this company's financials"), and confirm that the skill stays inactive when irrelevant by testing similar but distinct requests.

Functional tests cover three things: output consistency (whether multiple runs with similar inputs produce comparable results), usability (whether someone unfamiliar with the domain can use it successfully), and documentation accuracy (whether your examples match actual behavior).